Whenever an analyst at Mei's logistics company runs out of usage in Claude Desktop, the analyst messages whichever IT person is online. Mei already has an internal request form, but nobody finds it at the moment they need it.

Claude Desktop v20.24353.0 (2027-01-05) added two settings for third-party (3P) deployments that address this. `usageLimitRequestUrl` is a link to the organization's own page, where users who are at a limit can ask for more, so Mei points it at her form. `organizationHelpContact` names the person or team that users can ask for help, and it applies to deployments without the Enterprise Admin Console. Mei's company doesn't use the console, so she names her service desk there.

Before she puts either setting in a device profile, she has to update all devices.